Everything seemed done: the admin at a wedding-venue booking company clicked through the terms for a beta on Claude Platform on AWS. Yet the organization still has no access for its internal email-drafting tool, and the portal never asked anything about health data.

Access to Enterprise Frontier Safeguards (EFS) needs two things: accepted terms, and a record at Anthropic that the organization doesn't process protected health information (PHI). If the Verification Portal asks about PHI, follow its prompts. Here it didn't, so the admin asks the Anthropic account team to add the record.

The record has a consequence: it rules out HIPAA readiness for that organization. A company with both a Business Associate Agreement (BAA) and Legacy Zero Data Retention (ZDR) shouldn't make this confirmation for its current organization and should use EFS in a new one.